Client code that rejects Claude payloads above 32 MB may be enforcing an outdated number. On the first-party Claude API, a request of 100 MB fit within the limit from October 28, 2026, whether it was sent to the Messages API or to the Token Counting API. The limit in question is the maximum request size, which became 128 MB that day.